**Q: Inputs and outputs of the per-task auditor prompt in eval-audit-and-sweep?**

The template in the eval-audit-and-sweep skill (Anthropic's anthropics/cwc-workshops repository) takes three inputs: the task prompt as `{prompt}`, the reference answer as `{gold}` and a description of the grader as `{grader_description}`. Field names should be adapted to the eval's schema. It asks the auditing model to be conservative and flag only when reasonably confident. Seven flags are checked, each answered yes or no with a one-line reason if yes: `ambiguous`, `gold_suspect`, `answerable_from_memory`, `grader_too_strict`, `grader_too_lenient`, `trivially_cheatable` and `other`. The requested output is JSON with an overall verdict of "ok", "review" or "broken":

```
{"task_id": "...", "flags": {"ambiguous": {"flagged": bool, "reason": "..."}, ...}, "overall": "ok" | "review" | "broken"}
```